**Choosing the environment that `claude --cloud` uses by default**

To decide which cloud environment Claude Code selects by default when running `claude --cloud`, set `remote.defaultEnvironmentId`. All four settings files accept the key, but self-hosted environments are treated more narrowly. If the ID is a self-hosted `ccpool_` ID, Claude Code does not read it from `.claude/settings.json` or `.claude/settings.local.json`. It has to come from the user's settings, the organization's managed settings or the `--settings` flag.